Rate limits, ramp limits, and capacity are the three ceilings a Claude fast mode request can run into. Fast mode, turned on with `speed: "fast"`, has a dedicated rate limit separate from the standard ones, and it also has ramp limits, which can apply after a sharp increase in fast mode usage. A request that goes beyond the rate limits, the ramp limits, or available capacity fails with a `429` or `529` error.